# What a Claude plugin contains

A plugin is a bundle for Claude. It packages skills, MCP connectors, and commands and agents, so that one install adds all of them together. The plugin is saved to the account of the person who adds it. Someone who adds a plugin in claude.ai or the Claude desktop app therefore also has it in Cowork and Claude Code, with no second installation.

The parts of a plugin act in different ways, and the differences are worth knowing before adding one.

**Skills and commands** are instructions that Claude follows.

**Connectors** reach outside services, and they do so with the account that the user connects.

**Agents and hooks, local connectors, and mods** belong to a third group: they run code.

## Where agents and hooks run

Agents and hooks can run commands on the user's own computer in two situations: when Claude Code runs on that computer, and in Cowork sessions on that computer. Chat skips both agents and hooks. The exception is a conversation with the unified Claude experience, which combines chat and Cowork. The same plugin can therefore do more in one place than in another. Its hooks are skipped in an ordinary chat conversation, yet they can run commands during a Claude Code session on a laptop.

## What a mod is

A mod is code that runs inside Claude Code itself. It can change what Claude Code does and what Claude Code shows. Because a plugin added in claude.ai is also available in Claude Code through the account, a mod deserves attention even when the person adding the plugin is using the web app at that moment.